**Q: Two worries before I publish to the MCP Registry: other servers already do what mine does, and mine serves adult content. Is either a reason for removal?**

Neither one is. The official Model Context Protocol (MCP) Registry will not remove a server for doing the same thing as other servers, and it will not remove a server for providing or containing adult content. Each of these has a nearby case that does lead to removal, though. Submitting the same server multiple times under different names is spam, and obscene content falls under illegal content. These rules hold for `registry.modelcontextprotocol.io` only, and subregistries may moderate under policies of their own.